Setup in Anthropic's On-Call Kit (anthropics/oncall-kit) generates the files that a team does not copy in. At the repository root it produces `STACK.md`, `ONCALL.md`, `lessons.md`, `paging-log.md` and `alert-coverage.md`, and it also writes `eval/replay-results.md`. `STACK.md` is the capability-to-connector map, `ONCALL.md` is the standing policy covering paging criteria, routing and severity, and `lessons.md` is the living incident log.